The Admin role on a Claude Console account includes control over user feedback. A person with that role can manage whether members of the organization are able to submit feedback to Anthropic through the thumbs up / thumbs down controls. The Admin makes this choice with a feedback switch that can be turned on or off, found under Usage data and feedback on the Data retention page of Claude Console.